`ListWorkspaces` needs `"Resource": "*"` in an IAM policy for Claude Platform on AWS, because the action is scoped to the account and not to a single workspace. Giving an account-scoped action a workspace ARN has no effect. Place it in an Allow statement separate from those that target workspace ARNs:

```json
{
  "Effect": "Allow",
  "Action": ["aws-external-anthropic:ListWorkspaces"],
  "Resource": "*"
}
```